**Q: If I search a Zapier-connected app for "Maria" and exactly one record comes back, that's the right Maria, correct?**

Not necessarily. The build-connector skill in Anthropic's Small Business plugin has a Zapier reference that warns about this case. When the business owner gives partial or ambiguous information, such as a first name or a search term with several close matches, a lookup that returns one result is not proof that it found the right record. The reference tells Claude to list the candidates and let the owner pick rather than guessing. With only a first name to go on, the instruction is to show the possible matches and ask which one was meant.